**What a vault credential needs to refresh its OAuth token**

Refreshing an OAuth access token requires four settings: a client ID (`client_id`), a refresh token (`refresh_token_wo`), a token endpoint URL (`token_endpoint`) and the authentication settings for that endpoint (`token_endpoint_auth`). A version number for the refresh token (`refresh_token_wo_version`), a resource indicator (`resource`) and a scope (`scope`) may be added but are not mandatory. In the Anthropic Terraform provider, these seven arguments make up the `auth.mcp_oauth.refresh` block of `anthropic_beta_vault_credential`.

```terraform
refresh = {
  client_id        = "example_client_id"
  refresh_token_wo = "example_refresh_token"
  token_endpoint   = "https://auth.example.com/token"
  token_endpoint_auth = {
    client_secret_post = {
      client_secret_wo = "example_client_secret"
    }
  }
}
```